**Glossary: terms that govern web reach in Claude Managed Agents**

*Web tools.* `web_search` and `web_fetch` are two of the built-in tools in `agent_toolset_20260401`. Three kinds of restriction can narrow the hosts they reach, and each has an entry below: the per-tool domain list, `allowed_hosts`, and organization domain restrictions.

*Per-tool domain list.* This is an `allowed_domains` or `blocked_domains` array placed on one tool's entry in the toolset's `configs`. It travels with the tool and controls its reach whatever environment the session runs in.

*`allowed_hosts`.* An environment's list of permitted hosts. It bears on the web tools only when the environment uses `limited` networking.

*`unrestricted` networking.* Under this environment choice, the environment places no limit on `web_search` or `web_fetch`. A developer who wants an agent confined there writes a per-tool domain list, which does apply.

*Organization domain restrictions.* These are set for the whole organization, and they apply in sessions alongside the tool's own list. `web_search` returns only the results that both lists allow. `web_fetch` returns an error result when either list excludes the URL.

*Redirect.* With organization domain restrictions set, `web_fetch` is checked on more than the URL the agent asked for. Any URL that a redirect leads to must also pass both the organization's list and the tool's list, or the call ends in an error result.

*`max_content_tokens`.* This setting limits size rather than reach, and it exists only for `web_fetch`. Its value is a positive integer such as `50000`, the cap on fetched text that enters the agent's context. Binary content, PDFs for example, is not capped. Console users set it in the agent's **Raw** view.